Deleting the old bucket or revoking Anthropic's access right after a migration is premature. With customer-owned storage in Enterprise Frontier Safeguards (EFS, beta), the previous Amazon S3 bucket can still be the destination for new Sealed Safety Data for some time after a workspace is switched to another S3 bucket in a single save or request. The switch alone doesn't route new data to Anthropic-managed storage. This lag applies both to moving a workspace to a different bucket and to moving it off EFS.